Keeping a local copy of a Claude Enterprise plugin inventory accurate requires a periodic full re-list. Several kinds of removal produce no per-plugin event on the Compliance API Activity Feed: a Git synchronization dropping a plugin, deletion of the plugin's marketplace, and deletion of a member's account or of the organization. Compare your stored copy with a fresh, complete listing, since the Plugins API has no deletion report and a removed plugin is simply missing from the results.